`ANTHROPIC_ENVIRONMENT_KEY` and `ANTHROPIC_ENVIRONMENT_ID` are the environment variables a Python worker reads before serving wrapped Model Context Protocol (MCP) tools in a Claude Managed Agents (beta) self-hosted sandbox. With an MCP session open and its tools listed, the worker converts them and starts:

```python
environment_key = os.environ["ANTHROPIC_ENVIRONMENT_KEY"]
environment_id = os.environ["ANTHROPIC_ENVIRONMENT_ID"]

mcp_tools = [async_mcp_tool(tool, mcp_session) for tool in listed.tools]
await EnvironmentWorker(
    client,
    environment_id=environment_id,
    environment_key=environment_key,
    workdir="/workspace",
    tools=lambda env: [*beta_agent_toolset_20260401(env), *mcp_tools],
).run()
```

`listed` is the result of `mcp_session.list_tools()`. The `workdir` directory, `/workspace` here, must exist before the worker starts.